**Q: I'm writing the client-side parser for MCP resource reads. What fields should I expect in the response?**

Here is an example `resources/read` result in Model Context Protocol (MCP) version 2026-07-28:

```json
{
  "jsonrpc": "2.0",
  "id": 2,
  "result": {
    "resultType": "complete",
    "contents": [
      {
        "uri": "calendar://events/2027-06",
        "mimeType": "application/json",
        "text": "{\"busy\":[{\"startDate\":\"2027-06-03\",\"endDate\":\"2027-06-04\"}]}"
      }
    ],
    "ttlMs": 60000,
    "cacheScope": "private",
    "_meta": {
      "io.modelcontextprotocol/serverInfo": {
        "name": "calendar-email-server",
        "version": "1.0.0"
      }
    }
  }
}
```

Every MCP result has a `resultType`, and here it is `"complete"`. The data is in the `contents` array, whose item holds `uri`, `mimeType` and `text`. Two caching hints, `ttlMs` and `cacheScope`, appear next to it, and `_meta` reports the server's name and version under `io.modelcontextprotocol/serverInfo`.